**Release notes read as a pair: Claude Code 2.1.71 and 2.1.72**

Two back-to-back Claude Code releases touched some of the same features, and the second often extended the first.

Scheduling shows the pattern. Release 2.1.71 introduced cron scheduling tools for prompts that recur within a session. It also introduced `/loop`, a command that runs a prompt or slash command on a recurring interval, as in `/loop 5m check the deploy`. Release 2.1.72 added a way to stop such work: `CLAUDE_CODE_DISABLE_CRON`, an environment variable that stops scheduled cron jobs immediately, mid-session.

Both releases also lengthened the bash auto-approval allowlist, the set of commands that are approved automatically.

| Release | Commands added to the allowlist |
|---|---|
| 2.1.71 | `fmt`, `comm`, `cmp`, `numfmt`, `expr`, `test`, `printf`, `getconf`, `seq`, `tsort`, `pr` |
| 2.1.72 | `lsof`, `pgrep`, `tput`, `ss`, `fd`, `fdfind` |

The six additions in 2.1.72 reduced permission prompts for common read-only operations.

Other items in 2.1.72 were separate from these two threads. For VS Code, it added the URI handler `vscode://anthropic.claude-code/open`, through which a new Claude Code tab can be opened programmatically, optionally with `prompt` and `session` query parameters. It gave Claude Code an `ExitWorktree` tool, used to leave an `EnterWorktree` session. It also restored the Agent tool's `model` parameter, so the model could again be overridden for an individual invocation.